A clinical lab scientist works on a MacBook, and the container setup commands that a colleague sent her were written for Linux. She wants to know what to do on a Mac and how to tell whether it worked.

For macOS, the installation guide of the nextflow-development skill in Anthropic's bio-research plugin says to download Docker Desktop from https://docker.com/products/docker-desktop. That download takes the place of the `apt-get` commands that the guide gives for Linux.

To verify a Docker installation, the guide uses a single command:

```bash
docker run hello-world
```

She runs it in a terminal after installing Docker Desktop. The check matters for her Nextflow work because the guide's later test of the whole installation runs a demo pipeline with `-profile test,docker`, which uses Docker.